**I'm new to security tooling and the acronyms blur together. In the Snyk Security plugin for Claude, SAST is the one that checks my open source libraries, isn't it?**

No, that job belongs to SCA. The Snyk Security listing in the Claude marketplace separates the two by what they examine. SAST stands for Static Application Security Testing, and it analyzes source code for security vulnerabilities. SCA stands for Software Composition Analysis, and it detects vulnerabilities in open source dependencies. So a question about flaws in source code points to SAST, while a question about a vulnerable open source package that your application depends on points to SCA. The plugin supports both types.